Store directories are the only parts of `/mnt/memory/` that a self-hosted Claude Managed Agents worker (beta) syncs. Its file tools refuse writes to other paths under `/mnt/memory/`, and files placed there by a shell command never reach a memory store. Each store directory holds `.anthropic-memory-store`, a marker file tying it to its store. Should the marker be removed or altered while the directory still contains files, the worker skips syncing that directory and leaves it behind when it finishes with the session.